A secondary school teacher prepares lessons with Claude and wants her handouts sorted by subject. Her question is practical: which actions does a notes plugin offer for whole files, and which for the places where those files are kept?

Craft, listed on the Claude Marketplace as "Notes & second brain", says it gives Claude a persistent workspace to "organize everything into folders". Its tool list has four document tools and one folder tool:

```
documents_list
documents_create
documents_move
documents_delete
folders_list
```

The document tools carry the verbs list, create, move and delete. For folders, the one tool named on the Craft page is `folders_list`. Going by those names, the teacher finds actions for seeing her documents, starting a new one, relocating one and removing one, plus an action for seeing her folders. These five are part of the 24 tools that the plugin lists.